A gateway company resells Claude API access to developers and lists zero data retention (ZDR) among the options it offers them. Its engineers have written the code that labels each developer's requests, and they ask whether setup is finished.

For user profiles, which let Anthropic tell each end customer's traffic apart, a further step can apply. An end customer is a customer who uses Claude through the company's platform, like these developers. If an organization offers its end customers ZDR in promptable offerings on certain models, it needs to do the following:

1. Accept terms that cover the end customers' traffic.
2. Check which end customers are eligible.
3. Split its traffic into workspaces.

The terms come first, followed by the eligibility check and the workspace split. This work is in addition to creating user profiles, sending their IDs, and checking that requests carry them.